What does it cost to leave old session files alone for a few weeks? A product manager for a 3D-printing model repair service asks this after engineers rolled back self-hosted Claude Managed Agents and disabled idle cleanup, the feature that deletes a session's `/workspace` files after a set idle time.

The price is storage. While idle cleanup is off, idle sessions keep their files, and this service's sessions hold large mesh files. The team should watch disk space until the limit is back in place.

A filling disk doesn't change when cleanup can resume. It stays off while the deployment runs 0.17.x or earlier, and after a backup restore until the usual idle limit, such as 7 days, has passed. When neither applies, the team copies the files that it wants to keep and then puts the limit back.